# Worked Example: A Meeting Poll over Server Relay

Consider a Zoom App that lets participants in a meeting vote in a poll. The Collaborative Apps guide in the Zoom plugin (in the partner-built folder of Anthropic's knowledge-work-plugins repository) lists polls, along with games and dashboards, as the best uses of its server relay pattern. Server relay is a medium-complexity synchronization pattern that runs over Socket.io or WebSocket and treats the app's backend as the source of truth.

The client code is short:

```javascript
const socket = io('https://your-server.com');
const { meetingUUID } = await zoomSdk.getMeetingUUID();
socket.emit('join', { room: meetingUUID });

socket.on('state-update', (state) => renderApp(state));
socket.emit('action', { type: 'vote', option: 'A' });
```

Reading it line by line, the client first opens a Socket.io connection to its backend. Next it asks the Zoom Apps SDK for the meeting's UUID and emits a `join` event that uses the UUID as the room. The `state-update` listener calls `renderApp` whenever a state update arrives. The last line is the vote itself, sent to the server as an `action` event.

The meeting UUID works as the room identifier because `zoomSdk.getMeetingUUID()` returns the same value to all participants in the same meeting or room, so their clients all join under one name. Breakout rooms have a different UUID, which means that a participant running this code from a breakout room joins under a different room name.